A backend engineer at a logistics company has been told to move the team's Zoom automation off its old login method. He plans to ask Claude, with the Zoom plugin installed, and wants to know what an answer should cover.

The partner-built Zoom plugin in Anthropic's knowledge-work-plugins repository gives an answer pattern for this in its rest-api skill. For questions about migrating from the JWT app type to Server-to-Server OAuth, the skill tells Claude to do two things. First, Claude is to explain that the Marketplace JWT app type is deprecated for the REST API, which is the reason for the move. Second, Claude is to show the token request and where to store and refresh tokens server-side.

The skill notes that people making this switch commonly ask what `grant_type=account_credentials` and `account_id` are.